**Limiting where a local Claude Code session can connect**

Controlling network access for local Claude Code sessions takes two separate steps, because shell commands and the WebFetch tool are governed differently. WebFetch needs its own permission rules. Shell commands fall under a managed list of approved sites, which Anthropic's November 23, 2026 enterprise security guide describes at two levels. In the baseline, developers may extend the list that admins define in `sandbox.network.allowedDomains`. In the locked version, developer additions no longer count, which admins achieve with `allowManagedDomainsOnly`.